Within the first 2 slides, a research talk should signal the framework by which the work is to be evaluated. An application project can open with "This invention addresses [problem X] affecting [N] people", a technology project with "We're developing a technology that will enable [critical experiment X] for [community Y]", and a basic science project with "The goal of this work is to understand [fundamental process X] in [general system Y]". Both the timing and the three templates are advice from the Optimization Function Selection skill in Anthropic's bio-research plugin.